A marketing analyst asks Claude through the Claude API for several long case studies in one request, and the last one ends mid-sentence. She suspects a dropped connection and keeps rerunning the script.

The first thing to check is `max_tokens`, the limit on the length of a single response. When a prompt asks for more text than the limit allows, the reply cuts off partway. The Claude Cookbook notebook on sampling past max tokens, published May 8, 2024, shows this with the legacy model `claude-haiku-4-5`: a request with `max_tokens=4096` for five stories of at least 1000 words each ended mid-sentence in the fifth story. In the Anthropic Python SDK, this line on the response printed `max_tokens`:

```python
print(message.stop_reason)
```

Current models (Claude Opus 5.5, Claude Sonnet 5.5, Claude Fable 5.1 and Claude Haiku 5.5) accept up to 128K output tokens, so a higher `max_tokens` usually fits everything in one request.